Someone using a claude.ai Enterprise seat, Claude for Work, Cowork or Claude in Chrome is working in a product that falls under Claude for Enterprise and Claude Apps. Someone on Claude Free, Pro, Max or Ultra is using a consumer plan. Neither set of products is in scope for the Compliance API audit record of Anthropic staff viewing customer content, the capability named Access Transparency.